**Why synced plugins may be blocked in Cowork or the Code tab**

Synced plugins that are blocked in Cowork or in the Code tab in Claude Desktop can be the result of a change in effect since November 30, 2026. The block, which already applied in chat, now reaches those two places as well. It applies to Claude Enterprise organizations that have turned off the switch named "Plugins and skills".